`ant auth login --scope org:admin` is a command that provides an OAuth access token with the `org:admin` scope, the credential that the Claude API's Service Accounts endpoints require.

```
ant auth login --scope org:admin
```

A workload identity federation (WIF) rule is the other documented origin for such a token. Whichever route supplies it, the token is what authorizes calls under `/v1/organizations/service_accounts`, where Admin API keys are not accepted.